Suppose a script in Claude Managed Agents, running in a session with async tools (beta), makes a call and receives an error because new calls no longer run. The script tries one more call. The server responds by ending the script, waiting until its open calls have results before doing so. This sequence of one error followed by termination on the next attempt is what happens when the session has reached the cap of its session budget.